**`check_jti` on a federation issuer**

`check_jti` is a boolean setting of a federation issuer, an external OIDC identity provider registered in the Claude API. It decides whether the jwt-bearer exchange enforces JTI single-use, a form of replay protection, for tokens from that issuer. The check covers only assertions that carry a `jti` claim. Tokens without a `jti` are accepted with no single-use enforcement. The setting is an optional body parameter of Update Federation Issuer, `POST /v1/organizations/federation_issuers/{federation_issuer_id}`:

```json
{"check_jti": true}
```